**Q: A dream's usage in the Claude API shows two fields with "cache" in the name. What's the difference, and where do 1-hour cache writes get counted?**

One field counts writes and the other counts reads. In the Claude Dreams API (beta), a dream is an asynchronous job that reorganizes a memory store, and its `usage` object reports prompt cache activity in two numbers:

- `cache_creation_input_tokens` counts the dream's input tokens that were written to the prompt cache. It covers both the 5-minute and the 1-hour cache durations, so 1-hour writes are included here together with 5-minute writes.
- `cache_read_input_tokens` counts the dream's input tokens that were read from the prompt cache.

Input tokens that were neither written to nor read from the cache appear separately, in `input_tokens`.